**MCP Governance Working Group: which of its deliverables is past the planning stage?**

Just one. In the charter of the Model Context Protocol (MCP) Governance Working Group, the item to make the community values doc public under `docs/community/` is the only work item marked In progress. The other five active items are all marked Planning. Sarah Novotny champions the values doc, and its target date is 2027-02-28. The work belongs to the group's stewardship of MCP's stated community values, which includes turning the in-progress values workshop into a public artefact in that directory.